Stop reason, token usage and parsed tool input are all available after a Claude API response has been streamed in PHP, with no hand-written code for stitching the deltas (partial pieces of content) together. The Anthropic PHP SDK collects the events and returns them as one finished message, in which a tool's input is left empty if it was invalid JSON and therefore needs checking before use. The class that does this assembly is `Anthropic\Lib\Streaming\MessageAccumulator`.